**Sealed Safety Data storage** is one of two workspace storage settings for Enterprise Frontier Safeguards (EFS), in beta, on Claude Platform on AWS. It sets the destination to which Anthropic sends Sealed Safety Data. That data consists of prompts, responses, and model reasoning, all encrypted in Anthropic's format. Selecting your own bucket for this setting doesn't make the contents readable, because your team can't read Sealed Safety Data wherever it is kept.